The Primary Owner holds two security and data permissions on Claude Team and Enterprise plans that no other built-in role has. It can request data exports, and it can request Primary Ownership transfers. Owners share many other permissions with the Primary Owner but cannot make either request, and neither can Admins or Users.